A user of Claude Desktop on third-party (3P) can tell where a model's starting effort level (how much thinking goes into each response) comes from by reading the mark in the picker's **Effort** control. Without other configuration, a model begins at the level Anthropic recommends, marked **Recommended**. Where the organization's `defaultModelEffort` or `maxEffort` key sets the level, it is marked **Default**. This distinction holds from version 19.28495.1; earlier versions show **Default** in every case.